Fast mode for Claude Opus 5.5 is a research preview that, according to Anthropic, runs up to 2.5x faster in Claude Code and on the Claude Platform. It is priced at $8 per million input tokens and $40 per million output tokens. Those rates are double the regular Opus 5.5 prices of $4 and $20 per million tokens, and the 2.5x figure is an upper bound.